Surveyors at a land-mapping firm point Claude at field folders on their laptops. A developer wants a report that shows each folder's full contents at the time of the session, and she plans to get it from the transcripts. A folder of 300 files turns up as the four that Claude opened, and some sessions do not turn up at all.

Two exclusions in the Claude Compliance API account for this. On-device activity in local sessions (sessions on users' machines) that is never sent to Anthropic is not included, and local files that Claude did not read are an example. Local sessions for which zero data retention is in effect are not available either.

Her report can use transcripts for user prompts, assistant responses and tool activity. The folder inventory must come from the firm's own tooling on the laptops.